**Q: Code Review keeps listing a finding as open even though I answered it in a comment. I'm guessing I have to actually resolve the thread, not only reply?**

Your guess is right. Resolving a finding's thread is what stops later reviews from counting that finding as open, and a reply on its own does not do it. According to the Claude Code 2.1.268 changelog, Code Review added a note explaining this, placed under the still-open findings list in follow-up reviews. Resolve the thread for the finding you have dealt with, and later reviews will stop counting it as open.